**Six spellings of the `error.type` accessor**

`error.type` is the category string in a Claude API error, such as `rate_limit_error`, and each SDK exposes it on its error object:

| SDK | Accessor |
| --- | --- |
| Python, TypeScript, Ruby | `type` |
| C# | `Type` |
| Go | `Type()` |
| Java | `type()` |
| PHP | `getType()` |
| Rust | `error_type()` |

The accessor matters for streaming. An error event inside a stream has the stream's HTTP status of 200, or no status, so it never matches a status class (429 or 529, for example) or a class for an error code.